**Q: I'm nearly done with Lesson 4 of AI Fluency for Educators. Is there any credential, and where do I go afterward?**

The next lesson of this Claude Academy course gives you the opportunity to take a short quiz and earn a completion badge.

Two other courses follow on from it. AI Fluency: Framework & Foundations is the comprehensive course, with extended practice in the 4Ds (Delegation, Description, Discernment, Diligence) across all contexts. Completing it also earns a completion badge, which you can use to showcase your AI fluency skills to colleagues and administrators. Teaching AI Fluency is the one to look at if you want to bring AI Fluency to your students.